Each request from a recipe assistant begins with several pages of instructions, ingredient tables and house style rules. Its developer, working alone, notices that the prompt cache sometimes misses between one call and the next, and he has spent an evening rereading the long prompt, trying to guess which part changed.

Cache diagnostics on the Claude API addresses this problem. It compares consecutive requests and finds where the prompt prefix, meaning the leading part of the prompt, diverged between them. The developer can then see why the cache missed instead of guessing what changed in a long prompt. Anthropic has taken the feature out of beta. To use it, he includes the `diagnostics` object on his Messages requests, sends it on every turn, and sets `previous_message_id` to `null` on the first turn.